A custom `/headcount-recon` skill, saved from headcount reconciliation work in Claude Cowork, carries three things: the team's cost-center map, its break categories (the types of differences reported), and its loaded-cost assumptions. Sharing the skill with teammates lets HR, FP&A (financial planning and analysis), and Accounting reconcile from the same definition of a head.